When a build fails, a serverless function at a developer-tools company asks a Claude Managed Agents agent to investigate. It makes two requests, one to create the session and one to send the failure details. Occasionally the function times out between them and leaves a session with nothing to do.

Seeding the session with initial events collapses the two steps. From July 22, 2026, `POST /v1/sessions` accepted an `initial_events` list, and a non-empty list starts the agent loop in that same call. No separate send-events request is needed to begin work.

Two limits shape the list. It holds up to 50 events, and the accepted types are `user.message` and `user.define_outcome`. The function puts the build failure into a `user.message` event inside `initial_events` and makes a single request. If the list is empty, starting work still takes a send-events call.